**Helpers that raise when JSON is cut short at `schema_enforcement_failed`**

`client.messages.parse()` and stream helpers with an output format raise `pydantic.ValidationError` in Python, or `AnthropicError` in TypeScript, when a Claude model later than Claude 5.5 stops with `schema_enforcement_failed` and its JSON is cut short. A tool runner with an output format can raise the same error. The stop reason isn't named in it. Either catch the error, or call `client.messages.create()` and inspect the returned `response` before parsing:

```python
if response.stop_reason == "end_turn":
    texts = [block.text for block in response.content if block.type == "text"]
    data = json.loads(texts[-1])
else:
    print(f"No usable output: {response.stop_reason}")
```